**Q: Firewall cleanup: do we still need `a-cdn.anthropic.com` and `a-api.anthropic.com` allowlisted for our third-party Claude Desktop deployment?**

No. Claude Desktop v2.16120.0 (2026-09-29) removed both `a-cdn.anthropic.com` and `a-api.anthropic.com` from the third-party (3P) network requirements list, where they had appeared under nonessential telemetry. The app has not contacted either host since version 2.110.0, so firewall allowlists may drop them. There's no urgency, because leaving the two entries in place is harmless. When you edit the rules, match the names exactly: the removal named `a-api.anthropic.com`, with the `a-` prefix, which is a different hostname from `api.anthropic.com`.